A backend developer hears that Claude Code summarizes long conversations during breaks, but it has never happened to him, even after leaving a very full session for over an hour with the machine awake. His conversations run on a 200K context window.

The default threshold is the obstacle. Idle compaction applies only once a conversation's context reaches 200,000 tokens, and a conversation on a 200K window auto-compacts before it gets that far, so it doesn't qualify. Lowering the threshold with the `CLAUDE_CODE_IDLE_COMPACT_MIN_TOKENS` environment variable fixes that. In `settings.json`:

```json
{
  "env": {
    "CLAUDE_CODE_IDLE_COMPACT_MIN_TOKENS": "150000"
  }
}
```

Conversations that reach 150,000 tokens now meet the size condition. They must still satisfy the rest, such as the one-hour prompt cache TTL and `autoCompactEnabled` being on.